Overnight, the Java worker behind a property-maintenance agent crashed while a tool call was waiting for the landlord's approval. The restarted worker loads old events only to filter repeats, and the job never moves.

In Claude Managed Agents, a tool call evaluated as `ask` has paused for the client's decision. If such a call sits in the session's history with neither a confirmation nor a result, it is still waiting. A reconnecting client must answer it the same way as in the normal streaming loop:

```java
client.beta().sessions().events().send(session.id(), EventSendParams.builder()
    .addEvent(BetaManagedAgentsUserToolConfirmationEventParams.builder()
        .toolUseId(toolUseId)
        .result(BetaManagedAgentsUserToolConfirmationEventParams.Result.ALLOW)
        .build())
    .build());
```

`toolUseId` is the paused call's id, and `Result.DENY` refuses it. The decision comes from a person or the worker's own rule. When the worker is unattended, it denies.